**Before I write parsing code: what does Claude's JSON actually look like when the prompt says "list" and "list of dicts"?**

Anthropic's customer-feedback example shows it. The prompt asked for JSON with keys `"sentiment"` (positive/negative/neutral), `"key_issues"` (list) and `"action_items"` (list of dicts with `"team"` and `"task"`), applied to a complaint about a UI update and pricing. Claude's reply, trimmed here to one entry per array:

```json
{
  "sentiment": "negative",
  "key_issues": ["Poor UI/UX in recent update"],
  "action_items": [
    {
      "team": "Product",
      "task": "Conduct usability testing and iterate on UI based on findings"
    }
  ]
}
```

"List" became an array of strings, and "list of dicts" became an array of objects. If your parser depends on JSON that follows a schema, use structured outputs, unless you need more flexibility than a schema allows.